A performance engineer wants each lookup to return more rows at once in the Claude Cookbooks `desk_agent` auto claims eval. He changed the setting in one function call and is wondering whether that is enough.

It isn't. The `big_pages` option doubles three page sizes: estimate lines go from 15 to 30, ledger rows from 10 to 20, and catalogue numbers from 20 to 40. It also changes three tool descriptions. For that reason the same value has to be passed to all three functions that accept it: `tool_specs`, which lists the tools, `first_turn`, which builds the first user message, and `call_tool`, which returns tool results.

```python
tools = tool_specs(big_pages=True)
message = first_turn(item, big_pages=True)
result = call_tool(item, name, args, big_pages=True)
```

The default in each function is `big_pages=False`.